Android-MCP, an MCP server that links AI agents to Android devices, lists "Native Android Integration" first among its key features in the Claude marketplace. The feature means that the server interacts with UI elements on the device through two channels. One is ADB, short for Android Debug Bridge, and the other is the Android Accessibility API.